The fleet configuration profile that connects Claude Desktop to Claude for Government needs three keys.

| Key | Value |
| - | - |
| `bootstrapUrl` | `https://<claude-for-government-host>/gateway-api/user/bootstrap` |
| `disableDeploymentModeChooser` | `true` |
| `deploymentMode` | `3p` |

The first two are always required, and `deploymentMode` is required on Claude Desktop 4.16336.0 or later. The placeholder in the address stands for the domain name that the agency uses to access Claude for Government. Connecting the app takes no further keys, because Claude for Government delivers everything else to each user after sign-in.